Claude Opus 5.6 writes more concisely than Claude Opus 5.5. In rare cases its output is too terse for detailed work such as legal review. A developer who needs more detail can add the following text to the system prompt, which discourages the model from shortening work by dropping points:

```text
Do not set yourself a word, page or item target. Keep each point tight, but never shorten the work by leaving points out: the reader uses it as the full record and will not re-read the sources, so anything omitted is lost to them. Keep any summary short and let the body run as long as the material needs.
```